# Prompt review: shortening the account-intelligence system prompt

**Context.** A participant in the account-intelligence breakout of Anthropic's Agent SDK workshop (anthropics/agent-sdk-workshop) proposes replacing the starting `SYSTEM_PROMPT` in `config.py` with a shorter one.

**Proposed prompt:**

```
You are an account intelligence assistant. When asked about an account, summarize its health and recommend next steps.
```

**Lines of the starting prompt that would be lost** (QBR means quarterly business review):

```
Review interaction history — support tickets, QBR notes, recent touchpoints
Check the sales playbooks for relevant signals — churn risks, upsell triggers
Don't just summarize the data — interpret it.
```

**Comment 1: the result on A-2201 changes.** With the proposed text, the agent typically rates A-2201 (Pelledryn Data Sciences) "Strong" and advises a standard renewal plus an expansion conversation. That verdict is wrong, because the account's executive sponsor is leaving. The agent misses the departure entirely since it opens neither the interaction history nor the playbooks.

**Comment 2: the wording controls the depth.** A prompt that asks the agent to summarize health yields a dashboard-style summary. One that asks it to check the playbooks takes it to the rule that a sponsor's departure outranks usage metrics.

**Comment 3: the third line has its own job.** The first two lines get evidence in front of the agent. The instruction to interpret is what makes it weigh the sponsor signal against the usage signal, where it would otherwise list both neutrally.

**Verdict.** Keep the starting dig-deeper prompt for the assessment. The short version is useful for demonstrating how the miss happens.